Before committing a sprint to it, the owner of a small beekeeping-supply shop wants proof that Claude can answer customer questions about hive equipment. Her nephew, who maintains the store's site, prefers to test from a terminal with nothing installed beyond cURL.

One command against the Claude API is enough. It goes to `https://api.anthropic.com/v1/messages` and sets three headers: `Content-Type` declares a JSON body, `x-api-key` authenticates with his API key, and `anthropic-version` names the API version.

```bash
curl https://api.anthropic.com/v1/messages \
  -H "Content-Type: application/json" \
  -H "x-api-key: $ANTHROPIC_API_KEY" \
  -H "anthropic-version: 2026-10-21" \
  -d '{
    "model": "claude-opus-5-6",
    "max_tokens": 16000,
    "messages": [{"role": "user", "content": "What does a queen excluder do?"}]
  }'
```

Those three `-H` lines cover a basic call. Further headers come in only under conditions: `anthropic-beta` for beta features, and `anthropic-workspace-id` for a key scoped to the whole organization (though not on Admin API requests, which refuse it).